Making an agent more intelligent in a cost-effective way is one of the outcomes that Anthropic promises in "Getting more out of the Claude Platform", a Code with Claude session whose stated goals are to cut cost, manage context and boost intelligence. For the intelligence goal, the session's description on claude.com points to one named approach, which it calls the advisor strategy.